`VERTEX_REGION_CLAUDE_5_6_OPUS` and `VERTEX_REGION_CLAUDE_5_6_SONNET` are Claude Code variables that concern the region of the 5.6 models, Claude Opus 5.6 and Claude Sonnet 5.6, on Google Cloud's Agent Platform. Claude Code 2.1.354 made those models use the region set for 5.5 unless one of these variables is set. If the 5.5 region lacks the 5.6 models, 5.5 stays.